Every question that a field technician asks an elevator-repair assistant goes to Claude along with the same lengthy service handbook. The developer notices that replies start slowly and that the bill reflects sending that handbook again and again.

Prompt caching fits this pattern, because it caches prompt content and reuses it. The handbook is identical across requests, which makes it the content to cache. Prompt caching became available as a beta feature in the Claude API on August 14, 2024, with latency reduced by up to 80 percent and costs by up to 90 percent. Both figures are upper bounds. On December 17, 2024, prompt caching became available without a beta header. A January 15, 2025 update made it easier to use: when the developer sets a cache breakpoint, the API automatically reads from the longest previously cached prefix.